`thinking` and `redacted_thinking` are the two block types to remove when recovering by hand from the Claude API's 400 error "The block is bound to a different conversation." Begin with the block whose position the error gives as `messages.{i}.content.{j}`. Next, take out each `thinking` and `redacted_thinking` block that follows it, both within that message and in all later messages. Retry with the trimmed history, and do not put the removed blocks back into any subsequent request.